# Questions and Answers: `Host`, `Origin` and Session Headers on a Deployed MCP Server

The answers cover the Model Context Protocol (MCP) authorization tutorial's example servers for protocol revision 2026-07-28, which accept only localhost until reconfigured.

**Where are accepted hosts and origins set, and in what format?**

| Language | Where | Hosts | Origins |
| - | - | - | - |
| TypeScript | `allowedHosts` and `allowedOrigins`, passed with `host` to `createMcpExpressApp` | No scheme or port | No scheme or port |
| Python | `allowed_hosts` and `allowed_origins` on `TransportSecuritySettings` (from `mcp.server.transport_security`), passed as `transport_security` to `mcp.run` | Exact `Host` header value, with its port if any | Scheme included |
| C# | The example's `allowedHosts` and `allowedOrigins` variables | No scheme or port | Scheme included |

A Python entry ending in `:*` accepts any port.

**How does the listen address change?**
TypeScript uses the `app.listen` address, Python uses the `host` passed to `mcp.run`, and C# uses the `app.Run` URL, such as `http://0.0.0.0:3000`.

**What happens if a setting is omitted?**
The Python SDK checks neither header when `host` changes and `transport_security` is missing. The TypeScript SDK doesn't check `Origin` without `allowedOrigins`, so pass an empty list if no browser client connects. Express sends stack traces to clients unless `NODE_ENV=production` is set.

**Is an accepted origin enough for a browser-based client?**
No, because accepting an origin doesn't enable CORS. The server also needs CORS middleware that exposes `WWW-Authenticate` and answers preflight requests ahead of authentication.

**What should the server do with `Mcp-Session-Id`?**
A server that supports only revision 2026-07-28 ignores it, since that revision has no sessions. One that also accepts older clients never treats a session ID as proof of who is calling.